**Q: How should the dollar column in my eval results be computed? The rows come from several different Claude models.**

Compute it row by row from two things: the token counts you recorded from the Claude API response's `usage` block, and the model that actually served that row. Apply that model's own rates, including its prompt cache rates for cache-read and cache-write tokens. The price of a cache read differs by model, so no single figure works for all of your rows. A flat assumed rate is never the right basis for eval cost. To know which model served a request, read `model` from the response instead of trusting what you asked for.